Refreshing his inbox every few minutes, a developer at a recipe-scaling tool for commercial bakeries waits to learn whether Anthropic's safeguards program is active for the company. The portal steps are finished, but he wants proof before moving on.

The place to check is the Claude Console. For Enterprise Frontier Safeguards (EFS) on Claude Platform, the Organization Admin selects the organization that carries the bakeries' traffic, then opens the Programs page at platform.claude.com/settings/programs. A **Configure** button on **Enterprise Frontier Safeguards** means that this organization has access.

An absent button isn't an immediate failure. He waits a few minutes and reloads the page. If **Configure** still doesn't show, the setup may be one of the cases that need another step, and he checks those before connecting a bucket or creating a workspace.